Anthropic's Claude Cowork Product Guide says that the people who get the most out of Claude Cowork have no secret feature at their disposal. It credits three habits instead. These users front-load context, meaning they supply the relevant background at the start of a request. They are specific about what they want. They also know when to stop and hand the work off. The guide presents its tips as what separates "useful" from "I can't believe how much time this saves me."